# Side by side: a first-party organization and its Claude Platform on AWS counterpart

A company that already calls the first-party Claude API ends up with two Anthropic organizations after signing up for Claude Platform on AWS, the Claude API platform that Anthropic operates and customers access through AWS. Sign-up always provisions a fresh organization tied to the AWS account, and the old one cannot be converted in place. The new organization is also separate from any Claude Enterprise organization procured through AWS Marketplace.

| Topic | What happens in the new organization |
| --- | --- |
| Request and response shapes | Unchanged, because the platform serves `/v1/{endpoint}` |
| Base URL | Changes to `aws-external-anthropic.{region}.api.aws` |
| Authentication method | Changes to AWS credentials or an AWS Console API key |
| Headers | `anthropic-workspace-id` goes on inference and resource requests |
| SDK | The Anthropic SDK has a separate client class (in beta), such as `AnthropicAws` in TypeScript |
| Features | Some differ or aren't supported |
| Charges | Claude Consumption Units through AWS Marketplace, not prepaid credits |
| Spend limits, rate limit increases | Handled in the Claude Console |
| API key creation | AWS Console |
| Membership | AWS IAM |

The two organizations are independent, so both can answer requests during the same period. A team can move one workload this week and another later, continuing until all traffic reaches the new organization, without a single switch-over moment.

Costs arrive through two channels while that overlap lasts. The existing organization stays on the billing it already has, and traffic sent to the new organization is charged through AWS Marketplace.